**Q: How do processor payouts get reconciled on a Zoho Books close if there's no bank feed to search?**

By a CSV match. The Zoho Books connector has no bank-transaction list, so a payout from a payment processor cannot be found as a ledger line. Step 3 of the month-end-prep skill, in Anthropic's Small Business plugin, therefore goes straight to the CSV match described in the skill's paypal-settlements.md file. That match compares the processor's settlement report with the bank statement, which the owner uploads. The skill tells Claude to ask for the statement at the same moment it asks for the Profit and Loss export.